**`Anthropic\Core\Exceptions\*` class list for PHP**

`Anthropic\Core\Exceptions` is the dedicated namespace for Claude API exceptions in the Anthropic PHP SDK, so a full name reads `Anthropic\Core\Exceptions\RateLimitException`. The namespace includes two base classes, `APIStatusException` and `APIException`. Each specific class corresponds to one kind of failure.

| Class | Failure |
|---|---|
| `BadRequestException` | 400 |
| `AuthenticationException` | 401 |
| `PermissionDeniedException` | 403 |
| `NotFoundException` | 404 |
| `UnprocessableEntityException` | 422 |
| `RateLimitException` | 429 |
| `InternalServerException` | 500 and above |
| `APIConnectionException` | Network |